**Q: Python MCP server. How do I define a prompt?**

Write a function and put the `@mcp.prompt()` decorator above it. Pass the decorator a `name` and a `description`, and have the function return a list of messages that together form the complete prompt. A prompt here means a pre-built set of instructions that clients can request from the server and send to Claude.

```python
from mcp.server.fastmcp.prompts import base

@mcp.prompt(
    name="format",
    description="Rewrites the contents of the document in Markdown format."
)
def format_document(
    doc_id: str = Field(description="Id of the document to format")
) -> list[base.Message]:
    prompt = f"Reformat the document {doc_id} with markdown syntax."
    return [base.UserMessage(prompt)]
```

The prompt should be high quality, well tested and relevant to what the server is for.